**Opening every skill to a TypeScript agent**

For a TypeScript program in which Claude may invoke any skill discovered on the filesystem, load the user and project setting sources, set `skills` to `"all"`, and pre-approve the tools skills often need. These settings form the `options` object passed alongside `prompt` to `query`, the function exported by the Claude Agent SDK package `@anthropic-ai/claude-agent-sdk`.

```typescript
query({
  prompt: "Help me process this PDF document",
  options: {
    cwd: process.cwd(),
    settingSources: ["user", "project"],
    skills: "all",
    allowedTools: ["Read", "Write", "Bash"]
  }
})
```

Launch it where `.claude/skills/` exists in the working folder or an ancestor folder up to the repository root.